**Kensho Grounding citations in earnings-preview-single**

The earnings-preview-single skill of the S&P Global plugin (Anthropic's financial-services repository) uses the Kensho Grounding `search` tool for news, analyst ratings and consensus estimates. Each appendix row based on such a result must give the key finding or excerpt, the query used, and the URL that `search` returned, written as a clickable link. The URL is mandatory. If a result came back without one, the row says "Source URL not available" and still lists the query. The format is:

```html
"[finding/excerpt]" — <a href="[URL]" target="_blank">[Source Title or Publication]</a>. Query: search("[query used]")
```